The write-to-read ratio of the Claude prompt cache shows how much more a rewritten token costs than a cached one. A 5-minute cache write costs 1.25x the input price, and read prices vary by model. At list prices:

| Model | Cache read price | Write cost relative to a read |
| --- | --- | --- |
| Claude Fable 5.2, Claude Mythos 5.2, Claude Fable 5.1, Claude Mythos 5.1 | 0.025x input | 50 times |
| Claude Opus 5.5, Claude Sonnet 5.5 | 0.05x input | 25 times |
| Claude Haiku 5.5 | 0.1x input | 12.5 times |